**Server state in the MCP Inspector**

The MCP Inspector maintains the server's state between tool calls. It is the browser-based testing tool built into the Python SDK for the Model Context Protocol (MCP). Because state is kept, an edit made by one tool call persists and is still in place for later calls, which lets a developer verify the complete functionality of the MCP server.